After a reorganization, a legal operations manager learns that a different person now signs off on enforcement letters. He needs his team's tool to reflect the change and wants to know the options. The team runs the IP Counsel Plugin from Anthropic's claude-for-legal repository, whose skills all read a practice profile, a plain-English file about the practice, before doing any work.

He has three ways to update it. The first is to re-run setup, the interview that writes the profile:

```
/ip-legal:cold-start-interview
```

The second is to open `~/.claude/plugins/config/claude-for-legal/ip-legal/CLAUDE.md` and edit the text directly. The third is to tell a skill to record a new position. The file at that path survives plugin updates, whereas the `CLAUDE.md` that ships with the plugin is only a template and is replaced at every upgrade.